**Q: Can my Managed Agents session on Amazon Bedrock use the web search or web fetch tools? I was planning to switch them on in the tools override when I create the session.**

Neither is available there. The `web_fetch` and `web_search` tools are not supported in Claude Managed Agents sessions on Amazon Bedrock (beta API). When you call `POST /anthropic/v1/sessions` with an `agent_with_overrides` object, which replaces parts of an agent's configuration for one session, a `configs` entry in its `tools` list that names either tool fails with a 400 error.

Leave both names out of your `configs` entries. Keep in mind that the `tools` override is a full replacement of up to 256 entries, so whatever array you send becomes the session's whole tool configuration.